A support engineer for a greeting-card generator wants to reproduce a request over raw HTTP with curl, using the login she already has in the `ant` CLI rather than an API key.

`ant auth print-credentials --access-token` prints the bare OAuth access token, which goes on the `Authorization: Bearer` header:

```sh
curl https://api.anthropic.com/v1/messages \
  -H "Authorization: Bearer $(ant auth print-credentials --access-token)" \
  -H "anthropic-version: 2026-10-21" \
  -H "content-type: application/json" \
  -d '{"model": "claude-opus-5-6", "max_tokens": 1024, "messages": [{"role": "user", "content": "Write a birthday verse"}]}'
```

Her shell exports an old `ANTHROPIC_API_KEY`, which doesn't affect this call. `--access-token` always reads the named or active profile (saved login), and a set API key doesn't override credential printing. The flag is required, because the command without flags prints the entire credentials JSON. If the call answers 401, she can try adding `anthropic-beta: oauth-2025-04-20`.